**No tool runner help for my shell scripts?**

*I prototype Claude calls with cURL, port them to Ruby, and a colleague has a Swift app. What does the `claude-api` skill give each of us?*

For cURL, the `claude-api` Agent Skill covers the Messages API and Claude Managed Agents (beta), but the tool runner doesn't apply there. Once you port to Ruby you get all three: the Messages API SDK, the tool runner (beta) and Managed Agents (beta). Python, TypeScript, C#, Go, Java and PHP have that same full coverage.

Swift is an unsupported language, like Rust and C++. Your colleague still gets help, because the skill provides cURL/raw HTTP examples for those languages.